**`CLAUDE_CODE_SAFE_MODE` in Claude Code**

`CLAUDE_CODE_SAFE_MODE` set to `1` starts Claude Code in safe mode, which exists for troubleshooting a broken configuration. Some managed configuration stays on even in this mode. There is one exception to using the variable: when you launch with the `--bg` flag, pass the `--safe-mode` flag instead.

```bash
export CLAUDE_CODE_SAFE_MODE=1
claude
```